Hobbyists on a 3D printing forum ask a helper bot which nozzle temperature suits an obscure filament brand. The bot runs on the Claude API and always returns a confident number, even for products it has little to go on. The developer considered a blocklist of brand names, but new ones turn up every week.

A prompt change addresses the cause more directly. Explicitly giving Claude permission to say "I don't know", or to admit uncertainty in some other wording, is one of the basic strategies for minimizing hallucinations (false or context-inconsistent output), and it can drastically reduce false information.

```text
Answer this question about 3D printing materials.
If you aren't sure of a value, say "I don't know."

{{QUESTION}}
```

Hallucinations become less frequent with this instruction but do not disappear, so settings that could damage equipment deserve a check against the manufacturer's data.